`medium` first, then `high` on whatever failed, is one escalation policy Anthropic computed for Claude Opus 5.5 on its SWE-bench Pro subset; escalation here means re-running failed tasks at `high` effort. It solved 96.0% to 97.1% for about $0.24 USD. A second policy, `high` re-run on its own failures, solved 96.9% for $0.31 USD. Starting at `low` cost less than either, at about $0.17 USD for 96.4% to 97.5% solved.